The CAD administrator at a contract manufacturer is asked to support an estimating team whose assistant will work inside Autodesk Fusion. She wants to find where the calls it makes, and their known pitfalls, are written down.

For the `rfq-to-quote` skill in Anthropic's Claude for Manufacturing plugin, which carries a customer inquiry through to a quote, that file is `../design-space-explore/reference/cad-adapter.md`. It lives in the `design-space-explore` skill's folder, so the path leads out of the `rfq-to-quote` directory.

Claude is told to load it at step 7, the design step where an internal estimating model is built, and to do so before the first Fusion call. The file covers three kinds of call: create-from-scratch, save-as-new and STEP import. It also describes the connector behaviors that break those calls. Fusion has to be the desktop application, open, for this design step to use it.